**Pane (Claude Code mods)**

A pane is an area of the Claude Code interface that a mod, a plugin with hook code, opens and draws in. Its position depends on the terminal. In a wide fullscreen terminal, the pane is a sidebar beside the transcript. Otherwise, for example in a narrower terminal, it is a framed region above the prompt. When several panes are open at once, each one gets a tab that shows its title.